**Off-by-one worry: how do I chain Compliance API Activity Feed time ranges without adding or subtracting a second at the edges?**

No arithmetic is needed. Use `created_at.gte` for the lower bound and `created_at.lt` for the upper bound, then copy each window's `lt` value unchanged into the next window's `gte`:

```text
window 1: created_at.gte=2026-04-20T07:00:00Z  created_at.lt=2026-04-20T08:00:00Z
window 2: created_at.gte=2026-04-20T08:00:00Z  created_at.lt=2026-04-20T09:00:00Z
```

Consecutive windows then tile with no gap and no overlap. Set each `created_at.lt` at least 1 minute in the past. Clean tiling still misses an activity that is indexed after its window closed, so deduplicate on the activity `id` and either overlap windows by a few minutes or run a periodic reconciliation pass over an older window.